**One shared `tools` array for Claude Opus 4.7 and Claude Opus 5.5?**

*We call both models for desktop automation. My plan is to list both computer tool versions every time and let the API use whichever fits.*

That won't work. A single request can't declare `computer_toolset_20260801` next to a `computer_20251124` entry, so choose the entry per request, according to the model. Claude Opus 4.7 supports computer use only through `computer_20251124`, which requires a beta header. Claude Opus 5.5 on the Claude API accepts only the toolset and returns a 400 error for earlier versions.

Check the rest of the shared array as well. The toolset also can't appear in the same request as any other tool named `computer`, so a custom tool with that name has to be renamed or left out.